**Briefing: what the review file says about platform analytics, and what it leaves to chat**

The portfolio-rebalance-review skill in Anthropic's Claude for Financial Advisors plugin produces a written file and a closing chat message in Step 6. Its instructions to Claude separate what belongs in each where the analytics platform is concerned.

When the analytics run, the file carries two labelled disclosures. The Data Note states the platform's advisor-level fee preference next to the figures, since that fee affects the net numbers, and notes any difference from the net-of-fees basis of Step 1's performance. Claude only reports the preference; altering it is treated as a billing action and is out of scope. In the Current Allocation section, fund-health flags sit with the holdings they concern, each marked †, with one line beneath the section reading "† flagged by [platform]; not a recommendation".

When the advisor has not agreed to save a portfolio, the file is silent. It shows no pending figure, no gap line and no figure computed as a replacement, and the Data Note, Executive Summary and memo say nothing about the analytics being left out or why. A line about them would suggest to whoever reads the file that something is still owed. The explanation appears once, as a line in chat in Step 6's close.

Step 6's close also carries the explanation when the platform's security search fails outright, by refusing the call or returning an error in place of resolutions. No position can then be keyed, so there is nothing to build. Claude doesn't ask for a save, even conditionally, handles the case like a failed write, and names the failed search as the reason the analytics are out of the review.